A bicycle-shop repair-estimate service runs two linked Google Cloud projects. One holds the buckets for retained prompts and responses, and the other makes the calls to Claude. With storage active, the engineer has to decide which project to switch on and whom to approach first.

Enrollment in Enterprise Frontier Safeguards (EFS), in beta on Claude Models on Google Cloud (Google managed), concerns the project that calls Claude. Anthropic's side comes before Google's.

The engineer goes to the Verification Portal, finds **Programs**, and opens **Enterprise Frontier Safeguards**. In the **Google Cloud projects** list, the engineer turns on the calling project. Should that project not appear there, the next move is to ask the company's Anthropic account team. After the project is on, the same team is asked to have Google enroll it in EFS.